Late on a Friday, Sam, an IT administrator at a nonprofit, has to give an automation account full admin rights in one workspace. He has a terminal and wants one command, without writing a program.

The Claude API's beta Create Service Account Workspace Member endpoint works from curl:

```bash
curl https://api.anthropic.com/v1/organizations/workspaces/$WORKSPACE_ID/service_accounts \
    -H 'Content-Type: application/json' \
    -H 'anthropic-version: 2026-10-21' \
    -H "Authorization: Bearer $ANTHROPIC_API_KEY" \
    -d '{
          "service_account_id": "svac_01SDCCSbTxrXDpWc1phhtcfK",
          "workspace_role": "workspace_admin"
        }'
```

Sam sets `WORKSPACE_ID` to the target workspace and swaps in his own service account ID. Despite its name, the `ANTHROPIC_API_KEY` variable must hold an OAuth access token with the `org:admin` scope, because this endpoint does not accept Admin API keys. He obtains the token through `ant auth login --scope org:admin`; a workload identity federation rule is the other source. The request adds the service account as `workspace_admin`.